**Q: Today I hand each of my agents an OAuth token for a protected MCP server. Can self-hosted Claude Managed Agents fetch those tokens itself?**

Yes, with workload authorization grants (WAG), a beta feature within agent identity for self-hosted Claude Managed Agents. Once grants are set up, your server obtains an OAuth access token for each agent, and that token takes the place of the one you currently supply. The agent can then call an MCP server that an authorization server protects.

Note the unit: tokens are obtained agent by agent, so two agents calling the same MCP server each get their own. Your server gets them by signing a grant for the agent and trading it at the authorization server.